A developer of a spreadsheet analysis product tries to route all of a client's Claude traffic through that client's token, including requests that run code to produce charts. She wants to know which calls the token can actually carry.

A customer's OAuth access token from Linked billing, part of the Claude Platform OAuth beta, works on these endpoints only:

- `/v1/messages` and `/v1/chat/completions`
- `/v1/messages/count_tokens`
- the Models endpoints

Requests to any other endpoint go out as her operator service account. So does every request that she pays for herself. The chart requests fall into that group if they use billable code execution, because such requests can't bill a customer. Her routing layer therefore needs both credentials: the client's token for client-billed calls on the listed endpoints, and the operator service account for the rest.